**Briefing: why Node code is fenced off in `@anthropic-ai/sdk`**

*The constraint.* The Anthropic TypeScript SDK runs on Node, Deno, Bun, edge runtimes, and in browsers. Bundlers follow every statically resolvable import, and that includes a lazy `import('./relative/path')`. A `node:` builtin that ends up in the resulting chunk fails a browser build.

*The fence.* The repository's CLAUDE.md confines code that references a Node builtin to a module named `node.ts`, which the package.json `browser` field swaps for a shim, meaning a stand-in module. Everything else in `src/` is runtime-agnostic, and eslint enforces this. An `import type` of a builtin is fine anywhere, because types are erased.

*Who imports Node-only modules.* The preferred arrangement has the user import the module and pass it into the SDK. SDK-internal code doesn't import such modules, statically or dynamically. Where an internal reference can't be avoided, it goes through `src/internal/node.ts` with a lazy import, and the module is shimmed in the `browser` field. The shim is a `<name>.browser.ts` file with the same exports, which throw when they're used.

*Shortcuts that are ruled out.* Contributors may not hide imports from bundlers with `webpackIgnore` comments, variable specifiers, or `eval`. A reference to `process` at module scope needs a `typeof process` (or `globalThis.process?.`) guard covering it.

*What to use.* Environment variables are read with `readEnv`, not `process.env`. Outside Node-only modules, code uses `src/internal/utils/base64.ts` and `uuid4()` in place of `Buffer` or `require`.